Rahul maintains internal tools on a Windows PC. He copies his project folder's address straight from File Explorer, with single backslashes, and is about to paste it into Claude's settings so the app can launch his C# weather server.

For Claude for Desktop on Windows, the Model Context Protocol (MCP) server entry in `claude_desktop_config.json` writes the project path with doubled backslashes. The file is at `$env:AppData\Claude\claude_desktop_config.json` in PowerShell notation, and the entry for the tutorial's C# weather server reads:

```json
{
  "mcpServers": {
    "weather": {
      "command": "dotnet",
      "args": [
        "run",
        "--project",
        "C:\\ABSOLUTE\\PATH\\TO\\PROJECT",
        "--no-build"
      ]
    }
  }
}
```

So a folder shown as `C:\dev\weather` becomes `"C:\\dev\\weather"` in the JSON. The path is absolute, and the rest of the entry matches the macOS and Linux version. Rahul doubles each backslash, saves the file and restarts Claude for Desktop.